**Opening a conversation with a Claude Code session on another machine**

Before Claude Code 2.1.225, a session had to wait for a Remote Control session on another machine to write first and could then only answer. That release let it make the first contact by name, with `ListAgents` displaying those remote sessions as `name [ref]`. A safeguard covers duplicate names: if the recipient's own list couldn't be checked, an already confirmed Remote Control recipient is never replaced by a local session of the same name. Both changes belong to `SendMessage`.